In Claude Managed Agents, "consolidation" names a pattern for connecting to a session's events without gaps. It combines the live SSE stream, which has no replay, with a fetch of the session's event history, and it removes duplicates by event ID. The steps have a fixed order: open the stream, fetch the history to cover any gap, handle the history events, and only then read from the stream. A client applies it on every connection, the first one as well as each reconnect.